A market researcher's Java tool has Claude fetch web pages and streams long answers into a live view. He has two complaints: his error handling lumps oversized content in with every other fetch failure, and he wants the streaming path to do less work per chunk.

Version 2.62.0 (2026-09-10) of the Anthropic Java SDK addressed both. It added the `content_too_large` error code for the `web_fetch` tool, so his handler can treat that code as its own case.

It also listed two streaming performance improvements. The SDK began appending tool input JSON in place, and it began buffering text deltas, the incremental pieces of streamed text, instead of rebuilding blocks per delta. He gets the new error code and both improvements by upgrading the dependency to 2.62.0 or later.